**Q: I assumed switching off "Public projects" in Claude Enterprise only blocks new public projects and leaves existing ones alone. Correct?**

Only half of that is right. Turning "Public projects" off does stop anyone from making a new project public, but it also makes every existing public project private. Anyone who wasn't added to one of those projects loses access to it. A project is a workspace with its own persistent context and files, so members who relied on a public one without being added will be cut off from that material. Sharing doesn't end altogether: sharing with named people or with groups continues. Group sharing for projects is in beta, though, and the granularity available to you may differ from what another organization sees.